Usage and Cost Analytics API is the name of Anthropic's interface for following token consumption and the resulting costs across an organization. It serves Claude Console organizations as well as Claude Enterprise organizations. An Analytics API key, meaning an Enterprise Admin API key created in claude.ai with the `read:analytics` scope, works with it. Its subject is tokens and spend, which sets it apart from Anthropic's product analytics APIs.